**The Activity Feed handed me an Access Transparency event seconds ago, yet requesting its inclusion proof gives 404. Is the event missing from the log?**

Timing explains this case. An inclusion proof shows an event is committed in your transparency log (beta) under a checkpoint, the signed statement covering all entries up to that point. The feed can serve an event moments before a checkpoint covering its position is published, and the proof request returns `404` during that gap.

A covering checkpoint follows shortly, so wait briefly and retry. The situation to escalate is a proof that still cannot be obtained a day later.